Race organizers use a small app that answers runners' questions about the results report, which matters for about a day after the finish. The developer wants the upload to lapse after 24 hours and wants the admin screen to show when that happens.

The Claude Files API handles both in a single call. In the Python SDK (0.124.0 or later, no beta header), `expires_in_seconds` sets the lifetime counted from the upload, and the returned object reports the expiry time:

```python
temporary = client.files.upload(
    file=Path("report.pdf"),
    expires_in_seconds=86400,
)
print(f"Expires at: {temporary.expires_at}")
```

The value 86400 is one day in seconds. The admin screen displays `temporary.expires_at` with no date arithmetic of its own. The expiry can't be changed afterward, a message that references the expired file fails, and expiry isn't a guaranteed-deletion control.